Ruby's `Anthropic::BedrockClient`, available after `require "anthropic"`, connects the Anthropic Ruby SDK to Claude on Amazon Bedrock's `bedrock-runtime` endpoint. Its `messages.create` method takes `model`, `max_tokens` and `messages`, and returns a message whose text is `message.content.first.text`. Claude Opus 4.6 is among the models numbered 4.6 or lower, which don't support API version `2026-10-21` on Bedrock, so pin the SDK to the last major version before that one.

```ruby
require "anthropic"

message = Anthropic::BedrockClient.new.messages.create(
  model: "global.anthropic.claude-opus-4-6-v1",
  max_tokens: 256,
  messages: [{role: "user", content: "Hello, world"}]
)

puts message.content.first.text
```